**`(the conversation is too long for the check)`**

`(the conversation is too long for the check)` is a category that can appear in a Claude Code auto mode `gave no verdict` denial, which is issued when server-side classifier review returns no usable verdict. The fix is to shorten the conversation at the Claude Code prompt:

```text
/compact
```

Until the conversation is shorter, sending another message gets the same denial. If you turned auto-compact off, turn it back on so that Claude Code compacts on its own next time.